One request setting costs you the Claude API's messages cache when it changes, yet keeps thinking blocks valid on models with preserved thinking. An application that alters it mid-conversation should consider putting its cache breakpoints ahead of the variation point. The setting is `tool_choice`. Developers working in Java or PHP will see it written as `toolChoice`, and those working in C# or Go will see `ToolChoice`.